**How does a Claude Code channel tell an approval apart from ordinary chat text?**

With a regex that runs after the sender check. In the TypeScript `webhook.ts` example for Claude Code channels (research preview MCP servers that push events into a session), the inbound handler rejects unknown senders first, then tests the request `body`:

```ts
const PERMISSION_REPLY_RE = /^\s*(y|yes|n|no)\s+([a-km-z]{5})\s*$/i

const m = PERMISSION_REPLY_RE.exec(body)
if (m) {
  await mcp.notification({
    method: 'notifications/claude/channel/permission',
    params: {
      request_id: m[2].toLowerCase(),
      behavior: m[1].toLowerCase().startsWith('y') ? 'allow' : 'deny',
    },
  })
  return new Response('verdict recorded')
}

const chat_id = String(nextId++)
await mcp.notification({
  method: 'notifications/claude/channel',
  params: { content: body, meta: { chat_id, path: url.pathname } },
})
```

A match becomes a verdict for Claude Code and never reaches Claude. Everything else, including `yes` without an ID, is forwarded as chat. Here `nextId` is a counter and `url` is the parsed request URL.